**Can I list my own model again in `fallbacks`, maybe under an alias, to get a second try at a refused prompt?**

That trick doesn't work. In server-side fallback (beta, `server-side-fallback-2026-07-01`), entries are compared after aliases resolve, and each has to differ from the requested model and from every other entry. Each must also be among the requested model's permitted fallback models.

A list has 1–3 entries, and going outside that range returns a 400 error. The entries run in the order given, and each gets exactly one attempt before the next one runs. Only five keys are allowed on an entry: `model`, `max_tokens`, `thinking`, `output_config`, and `speed`. Anything else, `system` or `tools` for example, produces a 400 error.